Priya maintains a TypeScript service that sends long legal-style contracts to Claude through Amazon Bedrock. To guess how big each prompt is, she divides its character count by a fixed number, and the guess is often wrong.

The feature she wants is token counting, which measures a request in tokens, the units in which a model reads text. Anthropic's TypeScript Bedrock SDK, `@anthropic-ai/bedrock-sdk`, added support for token counting on the Bedrock client in version 1.4.0, released on 2026-12-16.

Priya should check which version her project has installed and move to 1.4.0 or later before she deletes her estimate. If she starts from a 0.x release, the upgrade also takes her through version 1.0.0 (2026-10-21), which added API version 2026-10-21 as a breaking change, so she should test the service afterwards.